**Delete Skill Version with curl on the Claude API**

Delete Skill Version, an endpoint in the Claude API's beta reference, can be called with curl against `api.anthropic.com`. The command below uses the `DELETE` method, sets `anthropic-version` to `2026-10-21`, and sends the API key as a bearer token. `$SKILL_ID` holds the skill's identifier and `$VERSION` identifies the version to remove.

```bash
curl https://api.anthropic.com/v1/skills/$SKILL_ID/versions/$VERSION \
    -X DELETE \
    -H 'anthropic-version: 2026-10-21' \
    -H "Authorization: Bearer $ANTHROPIC_API_KEY"
```